For a company acting as processor, meaning it handles customers' data for their purposes, the cold-start interview of Anthropic's privacy-legal plugin asks about six positions on data processing agreements (DPAs). It asks whether the company pushes its own standard DPA or takes customer paper, whether audit rights mean a SOC 2 report or on-site audits, and what the shortest agreed breach notification window is. It also covers subprocessor approval (notification only, or a customer veto), data location commitments, and deletion on termination, including how many days and whether deletion is certified.